**Briefing: which repositories Claude Code's diff pane reads, and how**

*Subject.* The built-in `diff` mod, which provides the `/diff` pane of uncommitted changes, can cover more than one repository in a session.

*Membership.* A session has the repository it started in, plus the repositories of folders added with `/add-dir` or `--add-dir`. Claude Code does not count a folder as added when the session can already reach it. A session that started outside any repository also has those below its folder: first the ones where Claude edited files, then any right inside the folder, unless that folder is the person's home folder.

*Switching.* Several repositories get a tab each at the top of the pane, or a menu when there are too many. A click selects one, and so do the left and right arrows while the pane has the keyboard.

*Access.* Git obeys a repository's own settings, and those settings can start other programs. For that reason the mod runs git itself only in the repository where the session started. Every other repository is read through `$.vcs.diff`, which refuses some, such as one the person hasn't trusted if its settings are unusual or commands run in a sandbox. A refusal shows as `Diff unavailable` with the reason.

*Other systems.* A version control system other than git is readable when a mod's `vcs.detect` hook names it and a `vcs.diff` hook answers for it. Rows come from a stat-only answer and hunks are requested by path. Lacking any hook's answer, the pane looks for git. For such a copy, the poll checks `revision` every 30 seconds and after each turn while the pane shows. An `unknown` produces `Diff unavailable` with its reason, and names, label and reason are stripped of invisible characters.